**Opening more of the web to Claude in Slack**

When Claude can't reach a site from a Slack channel, no single toggle opens the internet, because Claude Tag sandboxes connect only to allowed hosts. One public API is handled by an Owner or Claude Tag admin listing its hostname as a bundle domain. Wide access calls for an Owner to pin a **Full access** network environment on the scope. A domain entry of `*` lets requests passing through Agent Proxy go to any host, within the ports and methods it allows; this is called allow-all egress.